Requests for sector primers pile up in a shared queue, and a research operations manager starts each one by hand. She also has a list of sectors assigned to the team and would like primers for many of them at once.

The README of the `market-researcher` managed-agent template in Anthropic's GitHub repository anthropics/financial-services suggests two ways to start runs that match her two needs. One is to kick off a run from a research-queue event. The other is to fan runs out across a coverage map.

A run is directed by a steering event, a message that tells the agent what to produce. The template ships examples in `steering-examples.json`, which she can read before wiring anything up. The event names a sector or theme and an angle:

```
Primer: <sector or theme>, angle: <text>
```